**Skill sync in terminal sessions**

Skill sync in a Claude Code terminal session downloads the skills enabled for the user's claude.ai account. It applies to sessions where the user is signed in with that claude.ai account. The download begins when the session starts and runs in the background. Terminal syncing has a version requirement: Claude Code must be v2.1.273 or later.